**Q: What slash command turns on the trust and safety skill in the Claude for commerce plugin? I can't find it among the four.**

It isn't one of the four commands, because the skills load by topic. The Claude Code plugin in the Claude for commerce blueprint carries six skills, and they load whenever a Claude Code conversation matches them. The subjects are trust and safety, the architecture, prompt caching, UI as tools, evals, and merchant operations. So a conversation about trust and safety for your commerce agent is what brings that skill in. Don't confuse these six with the runtime skills: the shopping agent and the merchant agent each have five skills of their own.